**Q: Warp, the terminal company: who started it, when, and what's it built with?**

A: Zach Lloyd founded Warp in 2020 and is listed as its CEO in the company profile that Anthropic published on August 26, 2026. Warp is an AI-powered terminal and agentic development environment. According to that profile, its stack includes two programming languages, Rust and Golang, along with GitHub Actions and the Claude Platform. It also includes Oz, which is Warp's own internal agent orchestration platform. Oz is where Warp runs scheduled agents such as the one that proposes improvements to its issue triage agent.